Kenji imports tea, and last quarter's account activity included several payments he would struggle to explain from memory. The bank has asked nothing yet, and he would like to know in advance what might draw a question.

That is the purpose of orla-recipe-bank-eyes-check, one of the skills in Orla Finance Ai Recipes, a plugin on the Claude marketplace. It reads a business's own bank statement the way the bank's reviewers might, before they ask. The result is a list of the payments a bank may ask about. Beside each payment, the skill names the document that explains it, or gives 'not found'. Skills in the plugin work on an attached file, or on live books when the Orla plugin is connected. Any 'not found' entry shows Kenji a payment for which no explaining document turned up.